**Q: I have the ID of one Claude chat. How do I pull everything that was said in it through the Compliance API?**

Call the Get chat messages endpoint of the Claude Compliance API. It retrieves the message history and file metadata for one specific chat:

```
GET /v1/compliance/apps/chats/{claude_chat_id}/messages
```

The path parameter `claude_chat_id` is a string holding the chat's tagged ID, which is an identifier such as `claude_chat_abc123`. With that example value the request becomes:

```
GET /v1/compliance/apps/chats/claude_chat_abc123/messages
```

Each request covers only the chat named in the path. For attachments, the response gives you metadata such as the filename and MIME type. The file contents are downloaded through a separate endpoint.